To verify that HIPAA example settings took effect in Claude Code, test one managed computer after deployment and repeat after each edit. A working setup shows four results. The settings are confirmed as loaded. `curl https://example.com`, run by Claude, fails. `curl -I https://github.example.com`, with the real Git host substituted, returns an HTTP response since `sandbox.network.allowedDomains` lists that host. The telemetry collector receives Claude Code events, with `<REDACTED>` as the `prompt` attribute of `user_prompt` events. These steps come from `examples/settings/README-hipaa.md` in the anthropics/claude-code repository.